**Q: I'm new to tuning agents on the Claude API. Which speed settings are risky enough that I should test them together rather than just switch them on?**

The Claude Cookbook's latency optimization guide (November 2, 2026) flagged five levers that sped its example agent up alone but whose interactions were unclear:

- Prefetch, an agent-loop option, cut task time on the baseline but slowed the first token.
- Bigger pages, another loop option, cut task time but was measured only on the baseline.
- Model choice was mixed, since smaller models wrote faster but sometimes wrote more.
- Lower effort was faster, with accuracy costs that varied by model.
- Fast mode was much faster on Opus 5.5 but twice the price.

The guide ran these in a multivariate test against its accuracy bar.